**We leave the database host blank and let the client default. Still OK after upgrading?**

*Getting ready to upgrade self-hosted Claude Managed Agents. Our database connection string has a user and a database name but no host at all, and nothing else sets one.*

That setup won't start. After an upgrade from any release, the self-hosted Claude Managed Agents server needs a named database host, and it accepts the name from any of three places:

- the connection string itself
- the PostgreSQL service file that the string uses
- the `PGHOST` environment variable

One of them is enough. Check every connection string in your database settings this way, and make the change in the new release's files.